One helper function validates every text box in a Greek olive-oil exporter's tool for storing Claude's service logins, and it counts characters everywhere. Names written in Greek pass, but a long Greek username is refused after passing the check.

The Claude Tag API (beta, Claude Enterprise organizations only) uses two units for a Claude Tag Bundle credential. `display_name` is limited to 255 characters. The other text fields are limited in bytes: `username` 1–512, `password` 8,192, `key` 65,536, and each `path_prefixes` entry 128. Text whose characters take more than one byte reaches a byte limit sooner than a character count suggests.

A `display_name` over 255 characters, like any field past its limit, returns `400` with no error code. The helper needs two modes: characters for `display_name` and bytes for the rest.